A Discord bot connected to Claude Code can show senders that their message arrived by reacting to it on receipt with an emoji such as 👀. Turning that acknowledgment off takes an empty string in place of the emoji. The key that holds the value in `access.json`, the config file of the Discord plugin (anthropics/claude-plugins-official), is `ackReaction`, and this skill command clears it:

```
/discord:access set ackReaction ""
```